The memory tool on the Claude Developer Platform, a file-based system for storing information outside Claude's context window, operates entirely client-side through tool calls. Developers manage the storage backend themselves. As Anthropic described it when announcing the tool on September 29, 2025, this arrangement gives developers complete control over where the data is stored and how it is persisted.